**Why a tool is still called directly after code execution is added**

Adding the code execution tool to a Claude API request does not make other tools callable from Claude's scripts. A tool that says nothing about its callers defaults to `["direct"]`, under which a model such as `claude-sonnet-5-6` is guided to call it the traditional way. To steer calls into code only, the definition uses `["code_execution_20260120"]`. To permit either route, it uses `["direct", "code_execution_20260120"]`. The field that holds this array is `allowed_callers`, part of programmatic tool calling, which needs code execution version `code_execution_20260120` or later. It is guidance for Claude, so a direct call remains possible.

```json
"allowed_callers": ["code_execution_20260120"]
```